**How do I take the spend cap off a Claude Managed Agents session entirely, and how would my event listener notice?**

Update the session with a null budget:

```json
{"budget": null}
```

Your listener sees this in the `session.updated` event, which carries `budget: null`. No separate flag announces the removal. If the session was paused at its cap, removing the budget resumes the paused work automatically.

Be sure before you do it, because removal is one-way. Once a session's budget is removed, it can never be re-added to that session. When the goal is more headroom with some ceiling still in place, change the cap instead, choosing a value strictly greater than the session's consumed list cost (its usage at public list rates).